**Two places that accept a Managed Agents budget**

A budget, the hard spend ceiling in Claude Managed Agents (beta), can be supplied in two places. On a single session, it is passed when that session is created. On a deployment, the same budget is accepted, and the deployment applies it to each session that it starts.